The CB Insights plugin for Claude includes 12 tools whose names begin with `get_company_`. In the alphabetical order used on its Claude marketplace page, they are:

```
get_company_acquisitions
get_company_competitors
get_company_exits
get_company_funding
get_company_investments
get_company_investors
get_company_markets
get_company_news
get_company_outlook
get_company_profile
get_company_relationships
get_company_revenue
```

These make up most of the plugin's 15 listed tools, alongside `api_chatcbi`, `api_rag` and `company_advanced_search`.